While preparing a slide for her manager, a developer at a tutoring startup writes that Claude Sonnet 5.6 "answers 98.5% of Korean questions correctly." The figure comes from Anthropic's multilingual performance data, but she has misread what it measures.

The data consists of zero-shot scores, from questions asked without worked examples, on Global-MMLU. That benchmark extends the MMLU (Massive Multitask Language Understanding) test set to 42 languages. Every reported number is a percentage of the same model's English score, and for that reason English shows 100% for each model.

Her slide should say that Claude Sonnet 5.6 reaches 98.5% of its own English Global-MMLU score when tested in Korean. The number tells her how much performance carries over from English to Korean. It is not a raw accuracy rate.